**We use Microsoft Entra ID for our Claude connector, and the token request keeps dying with `AADSTS9010010`. What have we missed?**

Entra ID needs one more registration step. When Microsoft Entra ID is the authorization server for your remote MCP server, you must register the MCP server URL as an Application ID URI on your Entra app registration. Without it, the token request fails with `AADSTS9010010`, which is Entra rejecting the resource value.

This step comes in addition to Claude's usual discovery requirements: a `401` with a `resource_metadata` pointer, a `resource` field in the protected resource metadata that exactly equals the MCP server URL as users enter it in Claude, and your primary issuer listed first in `authorization_servers`.